**Troubleshooting: a tool runner agent uses far more tokens than it writes**

*Applies to:* the beta tool runner (`client.beta.messages.tool_runner`) in the Anthropic Python SDK, run without the `compaction_control` parameter.

*Symptom:* Claude's replies are short, yet token usage for the task is high.

*Diagnosis:* Log usage turn by turn. Every message that the runner yields carries `message.usage.input_tokens` and `message.usage.output_tokens`. To see the length of the history as well, copy `runner._params["messages"]` into a list inside the loop and print its size. In this snippet, `runner` is the object returned by `tool_runner`.

```python
turn_count = 0
total_input = 0
total_output = 0

for message in runner:
    messages_list = list(runner._params["messages"])
    turn_count += 1
    total_input += message.usage.input_tokens
    total_output += message.usage.output_tokens
    print(turn_count, message.usage.input_tokens,
          message.usage.output_tokens, len(messages_list), total_input)
```

*What to look for:* an input column that rises steadily while the output column stays small. The Claude Cookbook tutorial on automatic context compaction (November 24, 2025) logged this pattern on `claude-sonnet-4-6` with 5 support tickets. Output stayed between 56 and 372 tokens on every turn, whereas input began at 1,537 tokens and reached 9,475 by turn 37.

*Cause:* With no compaction, every turn adds tokens to the input of the turns after it. The growth is linear, it drives consumption up, and context limits can arrive quickly.

*Remedy:* Compaction clears the history and resumes from a summary. SDK-based compaction through `compaction_control` suits older models, or cases where a different, cheaper model should do the summarizing, and the tutorial requires Anthropic SDK 0.74.1 or later. On Opus 4.6, server-side compaction is the recommended route, and it needs no SDK-level configuration.